Whether a Claude app on AWS must base64-encode its images depends on the offering it calls. Freedom from that requirement points to Claude Platform on AWS. Mandatory base64 together with a 5 MB ceiling per encoded image in Messages API requests describes both Amazon Bedrock and Amazon Bedrock (bedrock-runtime).